**Long command rejected on Windows**

*I'm on Windows, and Claude Code tried to run a command with a huge block of text pasted inline. It came back with `it is too long to hand to PowerShell on Windows`. Yesterday I saw a similar one: `on Windows, one this long runs only if it can be checked whole`. Are these two different problems?*

Both messages are about command length, and they share one fix. Ask Claude to put the long text in a file and run a short command. You could type:

```text
Put that long text in a file, then run a short command that uses the file.
```

With the bulky content stored in the file, the command line that Claude Code hands to PowerShell stays short.